**Q: Why would a software subscription need its own review? A vendor contract is a vendor contract, surely.**

The saas-msa-review skill in Anthropic's claude-for-legal repository takes a different view. It states that SaaS agreements have a distinct risk profile from one-time vendor contracts, and it gives three reasons: "The dollars compound over renewals, the data accumulates, and the switching cost grows every month." All three concern what happens over the life of the subscription, including repeated renewals, a growing store of data and an exit that gets more expensive. The skill, which belongs to the commercial-legal plugin, says it reviews subscription agreements with that profile in mind.